**The `modelcontextprotocol/conformance` repository**

`modelcontextprotocol/conformance` is the GitHub repository that holds conformance scenarios for the Model Context Protocol (MCP). Its address is https://github.com/modelcontextprotocol/conformance. Writing scenarios for it is one of the ways contributors can help the project besides changing the specification, docs or SDKs. The scenarios matter to the proposal process, because a Standards Track Specification Enhancement Proposal (SEP) with observable protocol behavior needs one before it can reach Final.